**Waybill.ge: Documents and Public Lookups**

Waybill.ge is a plugin listed in the Claude marketplace. It connects Claude to a company's financial systems in Georgia, and users work with those systems in plain language. Part of what its listing describes concerns electronic documents, and part concerns public reference data.

*Electronic documents.* The plugin handles RS.GE e-waybills and e-invoices, that is, waybills and invoices in electronic form. The listing names two operations for these documents: a user can issue them, and a user can track them.

Petroleum special invoices are a separate document type with their own set of operations. Through Waybill.ge, a user can view petroleum special invoices. For the invoices that the user receives, two further choices exist, which are to confirm the invoice or to reject it. The confirm and reject operations are stated only for received invoices.

*Public reference data.* Two lookups round out this part of the plugin. The first checks companies in the public registry, which the listing identifies as NAPR. The second checks official NBG exchange rates.

The verbs mark the difference between these groups. E-waybills and e-invoices on RS.GE are issued and tracked. Petroleum special invoices are viewed and, when received, confirmed or rejected. Registry entries in NAPR and NBG rates are checked. In each case the request to Claude is written in ordinary words.